A short confirmation and a report on browser tabs can travel together in one answer to Claude. When your application finishes a `navigate` call from the browser use tool, it can return `{"type": "text", "text": "Navigated to https://example.com/docs"}` followed by a block whose type is `browser_state`. The answer to a `read_page` call is text that lists the page's elements. In both cases, the blocks belong in the `content` array of the `tool_result` that your application sends through the Claude Messages API.